Finding a relevant team in RingCentral Team Chat, joining it, leaving it or managing its members are all actions that can be started from Claude, subject to the permissions the user holds. Team search, membership changes and member management are grouped together as one of the key features of the RingCentral Chat plugin, a Claude marketplace connector that is currently in Beta.